Dropped thinking blocks are thinking blocks that the Claude API removes from a request, such as one replayed to a model unable to read it, or one hit by a history-editing-check `drop_block`. The messages cache changes from the dropped block's position onward, while the tools and system caches remain intact. No cache-preserving form exists for this case. By contrast, thinking blocks that the receiving model can read leave the prompt cache intact when they are passed back unchanged.